**Two things to capture before leaving the token screen**

An Owner has one opportunity to copy the value, and should also note the date on which it expires. The value matters because every request for a Claude Enterprise MCP tunnel can go to whichever tunnel client connects with it. It receives its name and lifetime on the tunnel's page in claude.ai, where the Owner clicks **Create connect token**; the result is the tunnel's connect token.